Before writing any integration code, Farid, a systems administrator at an architecture firm, wants a one-off check from his terminal showing who is in the designers' access group.

A single curl command against the Claude API's List RBAC Group Members endpoint does it. He sets two shell variables, `RBAC_GROUP_ID` for the ID of the RBAC (role-based access control) Group and `ANTHROPIC_API_KEY` for his key, and runs:

```bash
curl https://api.anthropic.com/v1/organizations/rbac_groups/$RBAC_GROUP_ID/members \
    -H 'anthropic-version: 2026-10-21' \
    -H "Authorization: Bearer $ANTHROPIC_API_KEY"
```

The key travels in the `Authorization` header as a Bearer token, meaning the word `Bearer` followed by the key. That header is in double quotes so the shell expands the variable. The host is `api.anthropic.com`, and the group ID sits in the path before `/members`. This beta organization endpoint works only for Claude Enterprise organizations, like the rest of the RBAC Groups API.